A spreadsheet export for a landscaping company's IT lead needs headers, and the developer wants one row per employee conversation with Claude's desktop apps. Which values will each row have, and which cells may be empty?

In the Compliance API (Claude Enterprise only), each entry in the `data` array from `GET /v1/compliance/apps/sessions/local`, the list of sessions on users' machines, looks like this:

```json
{
  "type": "compliance_local_session",
  "id": "clls_01HxKpLmNoPqRsTuVwXyZaBc",
  "organization_uuid": "9a1e0000-0000-0000-0000-000000000000",
  "workspace_id": "wrkspc_01SvYKoWVRVHoEbwESNvzYdR",
  "user": {
    "id": "user_01GpKpLmNoPqRsTuVwXyZaBc",
    "email_address": "engineer@example.com"
  },
  "product_surface": "cowork",
  "created_at": "2026-07-09T14:02:11Z",
  "updated_at": "2026-07-09T14:02:38Z",
  "tags": { "cost_code": "CC-4410" }
}
```

Allow blanks in two columns. `workspace_id` is `null` when no workspace was associated, and `user.email_address` is `null` when the account was deleted or the user has left the organizations the key can read. `user.id` is always set, and `tags` can be `{}`.